Whatever was saved when a Claude Compliance API key was created is the reference for later troubleshooting, since the complete secret appears a single time. If a client's value differs from that saved secret, the client is sending the wrong value. If the saved copy itself is wrong, perhaps cut short or altered when stored, create a new key. The 401 message that calls for this comparison is `API key is invalid.`